An operations analyst, Lena, has built a dashboard for warehouse supervisors. It holds all the right numbers, yet supervisors say they do not know where to look.

Her problem falls under Visual Hierarchy, the third dimension in the framework of the design-critique skill, which Anthropic publishes in the Design plugin of its anthropics/knowledge-work-plugins repository. The skill has Claude ask four things here: "Is there a clear reading order?", "Are the right elements emphasized?", "Is whitespace used effectively?" and "Is typography creating the right hierarchy?"

The skill's report template has a matching Visual Hierarchy part with three entries: what draws the eye first and whether that is correct, the reading flow (how the eye moves through the layout), and emphasis. Lena can give `/design-critique` a screenshot of the dashboard and read those entries to see how order and emphasis are judged.